A developer improving a Claude-based homework tutor has an agent session propose prompt changes each round. To be thorough, they ask the same session to produce a summary page displaying every conversation in the eval, including those set aside for final scoring.

That request conflicts with a rule of the hillclimb, Claude Platform's eval loop of proposing a change and rescoring it. The cases set aside form the held-out set, also called the test split, and they must stay held out. The session that proposes changes must not see held-out content, which limits what a custom results page (one beyond `report.html`) may show. In addition, nothing the page does show about a test case may feed the next change. If a test case's score falls, the tutor's next prompt edit cannot be designed around that case.